**Our Claude Docs document has several tabs. Does the download come as one file, and which URL do I hit?**

It arrives as a ZIP archive containing one Word (.docx) file for each tab that holds text. Take the document's ID from List code artifacts, where Claude Docs documents have `artifact_type` set to `claude_docs`, and call this Compliance API endpoint:

```
GET /v1/compliance/apps/code/artifacts/{artifact_id}/content?multi_file_format=zip
```

The archive reflects the document's current text. It leaves out comments, uploaded files, and edit history. Downloading Claude Docs through the Compliance API is in beta, and like the other chat, file, and project content endpoints, it is available only to Claude Enterprise organizations.